**Deleting message batches from Java: first supported version**

Deleting a message batch through the Anthropic Java SDK became possible on January 14, 2025, when the message batch delete endpoint was added. Anyone upgrading to that alpha also had a breaking change to handle, because the client's query parameter objects were moved onto a type named `QueryParams`. Both changes shipped in anthropic-sdk-java 0.1.0-alpha.7.